Budget season at a print shop has a developer working out how much API usage the company's Claude Team plan will fund for a quote-drafting tool. She multiplied 14 seats by a single figure and doubts the result.

Team plans include monthly Claude API credits, and the two seat types count differently. A Standard seat contributes $20 USD and a Premium seat contributes $100 USD. All of it goes into one pooled monthly balance capped at $500 USD.

Her plan has ten Standard seats and four Premium seats. That is $200 USD plus $400 USD, or $600 USD, so the cap applies and the shop receives $500 USD.

The count uses the seats on the plan at the start of the billing month. This holds for the first credit as well as every later one.